A developer at a tutoring company is starting a Zoom integration and wants to know which kinds of activity Zoom can notify her server about. She has lessons, recordings, tutor accounts and large public sessions to track, and she would rather see one organized list than read the whole documentation tree.

The Zoom plugin, a partner-built Claude plugin in the GitHub repository anthropics/knowledge-work-plugins, has that list. Its webhooks skill includes the reference file `references/events.md`, which catalogs webhook events, the notifications Zoom sends when an action happens. The file sorts them into four groups: meeting events, recording events, user events and webinar events.

She opens `partner-built/zoom-plugin/skills/webhooks/references/events.md` and matches each need to a table: lessons to meeting events, saved videos to recording events, tutor accounts to user events, and public sessions to webinar events.